What do `claude-mythos-preview`, `claude-haiku-4-5-20251001`, `claude-opus-4-5-20251101`, `claude-sonnet-4-6` and `claude-opus-4-6` have in common on the Claude API? Each accepts a fixed thinking budget, given as a number of tokens in `budget_tokens`. That way of controlling thinking is deprecated and intended for earlier models, for use where adaptive thinking isn't available. Requests that set a budget have a migration path to adaptive thinking and effort. The feature's name is extended thinking.